Stopping is sometimes the correct response to a 5xx or 429 error that would otherwise be retried. A retry loop that deletes projects in claude.ai's new projects experience through the Compliance API's Delete project endpoint (Claude Enterprise only) should inspect the response headers before the status code. One header tells the client not to send the call again, whichever error came with it: `x-should-retry: false`.